**The tail of the prompt has its own counter**

Everything placed after the final cache breakpoint in a Claude API request, such as a short new question following a cached document, is not eligible for the prompt cache on that request. Those tokens are neither reads nor writes, so they are tallied separately. With effective caching this tail is typically much smaller than the full input, a gap that anyone reasoning about costs or rate limits has to keep in mind. The `usage` field that holds the tally is `input_tokens`.